`product` names the product surface behind a row from `GET /v1/organizations/analytics/cost_report`, the legacy Claude Enterprise cost report (scope `read:analytics`). It is null unless product is in `group_by[]`, and it can be null on grouped rows whose usage cannot be attributed to a known surface. Values include `chat`, `claude_code`, `cowork`, `office_agent`, `claude_in_chrome`, `claude_design`, `claude-tag`, `chat_cowork_unified`, `claude_meetings` and `science`. `claude-tag` means Claude Tag, the Claude product in Slack, and `cc_security_autopatch` is work that Claude Security runs for the organization. Some unattributed usage appears as "other".